**Uses of alpha channel mode in the Zoom Windows Meeting SDK**

Alpha channel mode provides a mask for removing participant backgrounds from raw video. The Zoom plugin's raw video capture guide, in Anthropic's knowledge-work-plugins repository, names four use cases for it:

1. Custom virtual backgrounds, which replace participant backgrounds with custom scenes.
2. Mixed reality, which renders participants in 3D virtual environments.
3. A green screen alternative, which removes backgrounds without a physical green screen.
4. Video compositing, which layers participants over other content.